A community radio station gave its agent two functions from the station's own backend: one reorders tomorrow's playlist and one puts an announcement on air immediately. The backend executes whatever request arrives, and the volunteer developer assumed something upstream had vetted it.

In Claude Managed Agents (beta), these are custom tools, which your application runs. Their default permission policy is `always_allow`, and it passes every call to the application without a check.

Set the playlist tool to `auto`, so the server evaluates each call and allows, denies or pauses it. A broadcast cannot be taken back, so the on-air tool gets `always_ask`, which holds the call for approval. The same choice applies to a tool that relayed end-user text alone, such as a listener's message, should not trigger.

The backend must change as well: since it does the executing, it should run only the calls that are allowed.